`sandbox.filesystem.allowWrite` and `sandbox.network.allowedDomains` are the Claude Code settings to try before `sandbox.excludedCommands` when a program fails in the Bash sandbox. The first allows writes to more folders, and the second allows hosts (websites or servers). Either keeps the command sandboxed, while excluding it removes all sandbox limits.

```json
{
  "sandbox": {
    "filesystem": {"allowWrite": ["/tmp/build"]},
    "network": {"allowedDomains": ["example.com"]}
  }
}
```

Both go in `~/.claude/settings.json`. Keep allowed folders off `$PATH` and away from shell startup files such as `~/.bashrc`, and avoid broad hosts such as `github.com`. On Linux and WSL2, create each folder before adding it.